The `limit` query parameter of the Compliance API Activity Feed has a default of 100 and a maximum of 5,000. It caps how many activities Anthropic's endpoint places in a single response. Setting it to 1 retrieves only the newest activity:

```bash
curl --fail-with-body -sS \
  "https://api.anthropic.com/v1/compliance/activities?limit=1" \
  -H "x-api-key: $ANTHROPIC_COMPLIANCE_ACCESS_KEY" \
  -H "anthropic-version: 2026-10-21"
```

Being a cap, the value is an upper bound, and a page may hold fewer entries while more remain.